A logistics company's dispatch tools reach Claude Enterprise through an MCP tunnel on Kubernetes. The engineer let setup generate a fresh certificate authority (CA) and wants the pods restarted only if the new certificate is sound.

The Helm procedure for replacing a setup-created CA chains the restart behind a check that the stored CA signed the stored server certificate. The first command overwrites any `ca.crt` in the current directory, so move an existing file first.

```bash
kubectl -n mcp-tunnel get secret mcp-tunnel -o jsonpath='{.data.ca\.crt}' | base64 -d > ca.crt
kubectl -n mcp-tunnel get secret mcp-tunnel -o jsonpath='{.data.tls\.crt}' | base64 -d |
  openssl verify -no-CApath -no-CAstore -CAfile ca.crt &&
  kubectl -n mcp-tunnel rollout restart deployment/mcp-tunnel &&
  kubectl -n mcp-tunnel rollout status deployment/mcp-tunnel
```

The restart and status commands run only when verification passes. Without `OK`, revoke nothing. Substitute your install's name if it isn't `mcp-tunnel`.